**Q: Our shared request template includes Claude's advisor tool everywhere. Which of our services will notice that on the bill?**

The ones that send short, single-request tasks. The advisor tool, a beta feature that lets the executing model consult a stronger model, has a definition of about 1,000 prompt tokens. Those tokens go with every request that includes the tool, whether or not a consultation happens.

Multi-turn agent loops feel it less when prompt caching is on: after the first request, the definition is billed at the cache-read price. A one-request task has no later turns to spread the overhead across. Measure how often each service's model actually consults the advisor, and weigh that against the fixed tokens before leaving the tool in a shared template.